An agent that reconciles supplier invoices through the Claude API remains slow after its developer has tried caching and streaming. It reads long instructions, makes many tool calls and ends with a lengthy report. The next group of latency levers to test is loop and output changes, which covers three areas: input tokens, the agent loop (the repeated cycle of model calls and tool results) and output tokens.

These levers change what the model sees or what it writes, and that is their risk. A shorter prompt might lose an instruction that mattered, and a shorter report might omit a discrepancy. The developer should therefore time each change and check the reconciliations on an eval. By default this group comes after request and display settings and before tradeoffs such as lowering effort or switching models.